An event planner collects vendor and colleague feedback as comments on a Miro board for an upcoming conference, and before handing the threads to Claude she wants to see which functions touch comments. The Miro connector for Claude has three comment tools:

```
comment_list_comments
comment_reply
comment_resolve
```

These line up with the use case that the connector's listing calls acting on feedback agentically, in which Claude reads and resolves comments, replies in-thread and turns scattered discussion into a clear list of action items on the board. The names `comment_list_comments`, `comment_reply` and `comment_resolve` are the full set of comment tools shown for the Miro connector. Knowing this, she asks Claude to work through the catering and venue threads on her board.